Four psychology students want to know what they would actually receive before handing their group paper to Claude. One worries about being stuck with a single look, and another about who says what.

The example output in Claude Academy's "Turn research into presentations" use case, which runs in Claude.ai with the Canva connector, shows two deliverables. The first is a Canva presentation whose slides are organized by the themes and patterns that emerged from the data. It is offered as three design options, and the group chooses one and refines it in Canva. The second is a speaking script in DOCX format that distributes content logically across presenters, so that each speaker's insights set up the next. The students can open that script in Word to personalize the language, add their own examples and practice delivery.